# Support thread (illustrative): reviving a Claude Opus 4.1 documentation bot

**Developer:** Our bot edits Markdown files through the Messages API. It was built for Claude Opus 4.1, and we want it on Claude Fable 5.2. Where do the tools need work?

**Engineer:** Start with versions. Code from Claude Opus 4.1 or earlier moves to the latest text editor, code execution and computer use tools. Give the text editor the name `str_replace_based_edit_tool`, and delete whatever uses its `undo_edit` command.

**Developer:** We compare some tool arguments against expected strings with an equality check.

**Engineer:** Loosen that. Exact matching on a tool call's string parameters has to allow for trailing newlines. Also read tool input with a standard JSON parser, which is a step for Claude Opus 4.5 or earlier and so includes you.

**Developer:** Here are our beta headers:

```text
token-efficient-tools-2025-02-19
output-128k-2025-02-19
fine-grained-tool-streaming-2025-05-14
interleaved-thinking-2025-05-14
```

**Engineer:** All four come out. The first two belong to the 4.1 group and the last two to the 4.5 group, which also removes `effort-2025-11-24` if any request sends it. Once the streaming header is gone, enable fine-grained streaming on each user-defined tool that needs it.

**Developer:** What about the code that checks why a response ended?

**Engineer:** Add branches for two stop reasons, `refusal` and `model_context_window_exceeded`. A client of that age must handle both on Claude Fable 5.2.

**Developer:** Do the prompts carry over?

**Engineer:** Review them against Anthropic's prompting best practices first. The steps for Claude Opus 4.6 and 4.7 or earlier apply to your bot too, so schedule those as well.